Which API surface should a project target if Claude has to click and type on a desktop? The answer is the Messages API, at the `/v1/messages` endpoint, with the `computer` toolset or tool included in the request. A design that assumes desktop control inside Claude Managed Agents has to change, because Managed Agents lists this capability as not available. The capability is called the computer use tool, and it is a client-side tool: the developer's own code carries out the screenshots, mouse actions, and keystrokes that Claude asks for.